**Q: I'm new here and came across something called OpenText SDP while browsing the Claude marketplace. What is it for?**

OpenText SDP is a plugin listed on the Claude marketplace. It connects AI assistants to OpenText delivery products so that an assistant can securely search, create, and update work items and delivery data. The connection therefore covers both finding existing records and changing them: an assistant can look up work items, make new ones, and modify those already there. The listing describes OpenText SDP as the official Model Context Protocol (MCP) server for OpenText delivery products, and the page offers an "Add to Claude" link.